**My retry helper fixes one unfinished server call and breaks on another**

*Whenever a Claude API response ends on a `server_tool_use` block with no result, my helper re-sends the assistant content. It only works sometimes. Why?*

Two different responses can look like that, and `stop_reason` tells them apart. A `server_tool_use` block is a call to a tool that Anthropic runs, such as web search.

With `pause_turn`, no client `tool_use` block (a call to a tool your code runs) is ever waiting, so re-sending the assistant content as-is is correct. The exception is a request that enables Resumable Messages (beta), which continues with its resumption token.

With `tool_use`, your own tools were called. Send the response back followed by a new user message holding the client `tool_result` blocks. Your helper skips that message.